**Five mistaken beliefs about the SDK browser and computer toolsets**

The toolsets are beta classes in Anthropic's Python and TypeScript SDKs. "Claude" below means a supported model, for example `claude-sonnet-5-6`, and a driver is the component that operates the browser or desktop.

**"An agent can only automate software that has an API."** The toolsets let an agent work in a web browser or on a desktop, and that includes applications with no programmatic interface at all.

**"The two tools are the same thing under different names."** They work differently. With the browser use tool, Claude navigates webpages, reads them and interacts with them. With the computer use tool, Claude receives desktop screenshots and operates the mouse and keyboard.

**"The SDK brings the browser."** The developer supplies the driver. The SDK's contribution is the connection between Claude and the browser or desktop, and its tool runner can handle the agentic loop.

**"Every call Claude makes reaches the driver."** The SDK first runs whatever checks the developer has configured, and it forwards only the calls that pass. A URL policy for `navigate` is one such check, and an approval callback is another.

**"The quickstart driver can be shipped as it is."** The claude-quickstarts repository does contain an example browser driver, under `browser-toolset`, written in both Python and TypeScript. It drives Chromium over the Chrome DevTools Protocol (CDP). It isn't production code.